Reviewing code has no single correct procedure. Several approaches are valid, the right call depends on context, and rules of thumb steer the work. For such a task, written steps are enough for Claude: look at how the code is structured and organized, check for potential bugs or edge cases, propose changes that improve readability and maintainability, and confirm that project conventions are followed. Text-based instructions of this kind are the high-freedom style of an Agent Skill.